Tool failures, rework loops, approval or sign-in gating, connectors that were never set up, and output that missed what was asked are examples of obstacles in a team's Claude sessions. A smart report, available on Claude Enterprise plans, sorts obstacles like these into categories in its Most common pain points section. For further detail on one of them, a reader clicks into that category.